**Which environment variables in a gateway policy will prompt my developers?**

*I manage our Claude apps gateway and want to add a few `env` entries to a managed policy. Will developers get a prompt for every one?*

No. Claude Code applies some `env` variables delivered by a Claude apps gateway policy without showing the security approval dialog, the prompt where a developer accepts settings that arrive over the network. Model selection settings and numeric limits are examples of variables that apply silently.

Other variables can require the developer's approval. Three kinds always do when the value is non-empty: a proxy variable, a base-URL variable, and `OTEL_EXPORTER_OTLP_ENDPOINT`. When a delivered variable needs approval, the dialog names it, so the developer can see which entry triggered the prompt.